Permit filings, association rosters and review sites are public places to find prospects when a small business owner has no Apollo connection. A list assembled this way comes out shorter than one from a data provider, and the owner should be told so, along with the assurance that each row was actually checked. No apology is called for: lists drawn from the web are often better row for row, and Claude is meant to state that directly. Both the fallback method and the quality claim come from lead-finder, a skill in Anthropic's Small Business plugin.